**I'd like a dashboard of today's Claude token usage that's reasonably current. The new analytics API runs hours behind. Is there anything quicker?**

Yes, the legacy Admin API usage report. Call `GET /v1/organizations/usage_report/messages` with `bucket_width=1h` or `bucket_width=1m`. It trails by about 30 minutes, whereas data in the beta Usage and Cost Analytics API typically lands within 4 hours and may need 24.

A bucket is reported only once it has ended, so the hour or minute in progress won't be there. For the same reason `1d` is no use for today: it stops at the most recent UTC midnight. This report is available to Console organizations and on Claude Models on Google Cloud (Anthropic managed), but not on Claude Platform on AWS.